**Get Cost Report (Claude API)**

Get Cost Report is an endpoint of the Claude API that returns a report of an organization's Claude API costs. The amounts are expressed in USD, and they are aggregated into daily buckets, meaning the costs are grouped by day. It is called with the HTTP GET method on this path:

```
GET /v1/organizations/cost_report
```

Anthropic's documentation lists it under the heading Cost Report and marks the endpoint with the label "[Legacy]".